Scribd, Inc.'s team conducted extensive human-led evaluations while comparing models for generating document metadata such as descriptions. It relied heavily on the company's content operations department to assess the quality of the AI-generated output. Anthropic's case study notes that as the team narrowed down its options, attention shifted to scaling, throughput and cost. Scribd, Inc. ultimately chose Claude for the work.